**Q: Need to pull just version 1.0.0 of my server from the MCP Registry. Command?**

Run `mcp-publisher status` with the status `deleted`, then give the server name followed by the version:

```bash
mcp-publisher status --status deleted --message "No longer maintained" \
  io.github.my-username/my-server 1.0.0
```

Here `io.github.my-username/my-server` is the server name and `1.0.0` is the specific version being deleted. "Deleted" is a status in the MCP Registry: it hides the entry from default API listings, but the metadata is never permanently removed, and setting the status back to `active` restores it. The MCP Registry, the Model Context Protocol service at `https://registry.modelcontextprotocol.io`, is in preview, so breaking changes may occur before general availability.